**Pull request description: move the Go, Java, and Rust services off the Google managed offering**

*Summary.* This change migrates three services from Claude Models on Google Cloud (Google managed) to Claude Models on Google Cloud (Anthropic managed), where Anthropic runs the Claude API behind our Google Cloud project.

*Done before this PR.* All account setup steps are complete. Every identity that calls the new offering holds `roles/claude.user`. The project and workspace ID are set as environment variables, and each service has the SDK package that provides the new client. Reviewers reusing this PR as a template should read the data retention terms first if their workload relies on a zero data retention (ZDR) arrangement.

*Client changes.*

| Service language | Removed | Added |
|---|---|---|
| Go | `vertex.WithGoogleAuth()` | `googlecloud.NewClient()` |
| Java | `VertexBackend` | `GoogleCloudBackend` |
| Rust | `vertex::ClientBuilder` | `google_cloud::Client` |

*Model IDs.* For models earlier than Claude 4.6, the `@` ahead of the snapshot date becomes a hyphen. All three services go from `claude-haiku-4-5@20251001` to `claude-haiku-4-5-20251001`. Apart from model IDs and features, Messages API calls are untouched. Each feature the services use was checked against the new offering's feature support.

*Not included.* The cURL smoke script needs a new URL, new headers, and a new body, so it gets its own PR.

*Open item.* The Java service uses a regional endpoint today. Anyone on a regional or multi-region endpoint should confirm which location the Anthropic managed offering uses.

*Test plan.* Send one test request to confirm the setup, then run each service. Review rate limits before production traffic moves.